Biostatistician review, IRB approval, FDA feedback and the sponsor's unfinished TBD items all still stand between a protocol foundation generated by the clinical-trial-protocol skill and a finished protocol. The skill, published in Anthropic's anthropics/healthcare GitHub repository, has Claude write these caveats down together with a draft label:

```json
"DRAFT for planning purposes",
"Requires biostatistician review",
"Requires IRB approval",
"Requires FDA feedback",
"Sponsor TBD items require completion"
```

They appear among the entries of the `notes` field in `waypoints/02_protocol_metadata.json`, which Step 2 produces.